Two business units at an insurer both run Claude through AWS, one on Amazon Bedrock and one on Claude Platform on AWS. Mei, the platform administrator, wants a single signing helper for their prompt-size checks and assumes that "AWS credentials" means identical settings.

Much is shared. Requests to Claude's beta count_tokens endpoint on both platforms are signed with AWS SigV4, pass `--user "$AWS_ACCESS_KEY_ID:$AWS_SECRET_ACCESS_KEY"`, and send `x-amz-security-token: $AWS_SESSION_TOKEN`. The service name in the signature is what changes:

```bash
# Amazon Bedrock
--aws-sigv4 "aws:amz:$AWS_REGION:bedrock-mantle"

# Claude Platform on AWS
--aws-sigv4 "aws:amz:$AWS_REGION:aws-external-anthropic"
-H "anthropic-workspace-id: $ANTHROPIC_AWS_WORKSPACE_ID"
```

Of the two example requests, only the Claude Platform on AWS one includes the `anthropic-workspace-id` header. Mei makes the service name a parameter of her helper and attaches the workspace header only for that platform.